**How can I see which workspaces a service account belongs to?**

*Q: I have a service account in our Anthropic organization and can't remember which workspaces it was added to. Is there an API call that tells me?*

Yes. The Claude API has an endpoint called List Workspaces For Service Account, and it returns the workspaces a given service account is a member of. Send a GET request to:

```
GET /v1/organizations/service_accounts/{service_account_id}/workspaces
```

The one path parameter, `service_account_id`, is a string holding the ID of the service account you want to look up. Authenticate with an OAuth access token that has the `org:admin` scope, because this endpoint does not accept Admin API keys.